**Q: I'm new to this and a bit lost. Each result from `anthropic_federation_issuers` has an ID, a name and a URL. What's the difference, and which one gets compared with incoming tokens?**

The URL is the one that tokens are compared with. Each item returned by the `anthropic_federation_issuers` data source in the Anthropic Terraform provider has these three read-only strings:

- `id` is the tagged ID of the federation issuer.
- `name` is a slug identifier chosen by an admin.
- `issuer_url` is the value of the `iss` (issuer) claim.

An incoming JWT (JSON Web Token) must carry an `iss` claim that matches `issuer_url` exactly, so a value that is merely similar does not count as a match.